# Glossary: fields of a search result and a citation in Claude's web search tool

The web search tool of the Claude Messages API describes each web page in two kinds of object. A search result (`web_search_result`) is a page that the search returned. A citation (`web_search_result_location`) links part of Claude's answer to a page that supports it. In the Messages API, citations are always enabled for web search.

**`url`** appears in both objects. On a result it is the address of the source page, and on a citation it is the address of the cited source.

**`title`** also appears in both, naming the source page or the cited source.

**`page_age`** belongs to results and tells when the site was last updated, for example `"April 30, 2025"`.

**`cited_text`** belongs to citations. It is an excerpt of the cited content, at most 150 characters long.

**`encrypted_content`** belongs to results. An application must pass it back in multi-turn conversations, because the API decrypts it on later requests and restores the search results in Claude's context. A request in which the value is missing or modified fails with a 400 validation error.

**`encrypted_index`** belongs to citations. It is a reference that must likewise be passed back when the conversation has more turns.

Two rules follow the split between readable and encrypted fields. For history, the application returns the assistant's content blocks exactly as it received them, which preserves both encrypted values. For token accounting, the three readable citation fields (`cited_text`, `title` and `url`) are counted toward neither input tokens nor output tokens.